Rewriting Claude's reply on screen as it streams is possible in Claude Code, one batch of lines at a time. A hook receives each group of newly completed lines in a single call, and Claude Code renders the hook's replacement instead of the original lines. A handler for interactive sessions should be ready for several invocations on a lengthy message and possibly only one on a brief message. The hook event that works this way is `MessageDisplay`.